**One display helper for MCP prompts and tools: use `title`, else `name`. Any catch?**

Tools are the catch. The Model Context Protocol (MCP) specification 2026-07-28 says that an object without a `title`, the human-readable label meant for user interfaces, should be displayed by its `name`. That fallback works as you describe for a `Prompt`. For a `Tool`, there is a step in between: if `title` is missing and `annotations.title` is present, `annotations.title` should be preferred over `name`. Your helper therefore needs a tool-specific check that looks at `annotations.title` before it settles on `name`.